**Which Trussi AI tools are for creating records?**

The Claude marketplace listing for the Trussi AI plugin shows three tools whose names begin with `trussi_create`:

```
trussi_create_calendar_event
trussi_create_comment
trussi_create_quote
```

A tool here is a named operation that the plugin makes available to Claude for working with the Trussi roofing CRM. These three names correspond to actions the listing describes: creating calendar events, adding comments and creating quotes. The listing says such actions are taken with the user's permissions, and that write is a scope separate from read, approved when the user connects.